Consider this line of Python, as Claude might write it inside a code execution container:

```python
rows = json.loads(await query_database({"sql": "<sql>"}))
```

The argument is one dict, and the awaited async function yields a string, which explains the `json.loads` call that turns it into rows. The string is whatever text the developer's application sent back in the `tool_result`. This is how tool output reaches Claude's code under programmatic tool calling on the Claude API.